**Design note: keeping an eval useful after the audit**

An eval for a Claude API application (test cases, a scoring rubric and often a judge that grades outputs) is best run as a living suite. Whatever an audit finds, it is worth recommending three maintenance habits to the owner:

- New failure modes seen in production are turned into cases.
- Saturated items, which no longer separate the systems being compared, are made harder.
- The judge is re-calibrated when it drifts.

A second recurring practice targets the labels. Every so often, give a strong model the cases, the rubric and a few graded transcripts, and ask it where a reasonable person would disagree with the label.

Both recommendations stand even when the audit comes back clean. Finding nothing wrong is a legitimate outcome, and the auditor should state it directly without inventing worries to fill space. A short report can say the eval looks sound and then suggest the two practices.

When an audit does surface problems, many of them need only a small edit, and the auditor's job includes fixing as well as flagging. Typical small changes are:

| Change | Where it applies |
|---|---|
| Add a `status` field | Result rows |
| Pin a seed | Sources of randomness |
| Normalise before comparing | Output-versus-expected comparison |
| Randomise A/B | Pairwise comparisons |
| Re-draw the split | Train and test sets |

For findings of this size, the auditor should offer the fix and make the change. Leaving the owner with a bare list of flags does less for them.